A developer who needs a model that reads both text and images, answers in text, handles several languages and uses tools can pick any current Claude model, because those capabilities don't separate one from another. Image input, text input, text output, multilingual capabilities and tool use are all supported by Claude Haiku 5.5, Claude Sonnet 5.6, Claude Opus 5.6 and Claude Fable 5.2, the four models that make up Anthropic's latest lineup.